**I save `event.message.model` from the first event and stop there. What am I missing?**

You're missing handovers that happen later. With server-side fallback (the Claude Platform beta behind the header `server-side-fallback-2026-07-01`), a refused request is retried on another model in the same call, possibly after text has streamed. The `message_start` value is the right starting point, but you need to overwrite it each time a `content_block_start` event opens a block of type `fallback`.

In the Python SDK, where `stream` is the result of `client.beta.messages.create(...)` with `fallbacks="default"` and `stream=True`:

```python
model = None
for event in stream:
    if event.type == "message_start":
        model = event.message.model
    elif event.type == "content_block_start":
        block = event.content_block
        if block.type == "fallback":
            model = block.to.model
```

After the loop, `model` names the model that answered, unless the stop reason was `refusal`, in which case none did.